**Q: When the agent finally gets to Canopy's React frontend, where does it begin? I'd probably jump straight to the Kanban board, but I suspect the plan disagrees.**

It does. Phase 3 of the Canopy build plan, in Anthropic's archived anthropics/riv2025-long-horizon-coding-agent-demo repository, begins with the data layer: a typed fetch wrapper using endpoints from @canopy/shared, then React Query hooks around it such as `useProjects`, `useIssues` and `useSprints`.

Routing and the global layout follow, then project and issue CRUD, and only after those the board view with drag-and-drop. Later steps add the issue detail panel, a drag-and-drop backlog, sprint management and planning, labels and components, epics, search with MiniSearch, a JQL-like filter parser, burndown and velocity charts, and the dashboard home page. The agent commits after each major feature group.